**Q: My understanding is that I can read my Levels coach's messages in Claude but not write to the thread. Correct? And what else can I pull up?**

That's correct. Through the Levels connector, coach message threads are available in Claude as read only. Levels is a service that connects a continuous glucose monitor, food logs and lab results, and its connector exposes several other things for viewing beyond glucose and meals. You can see your lab results and biological age, summaries of your health documents, your program and habits, and app insights. You can ask Claude about this Levels data in plain language.